`uplift`, in the verdicts of the code-modernization plugin's modernize-preflight command, needs Check 3 (build toolchain) green for the target version. For a version bump, three more questions apply. Having the old version's runtime as well allows a true dual run; target-only degrades equivalence to recorded outputs. A missing migration tool (`upgrade-assistant`, OpenRewrite, `pyupgrade`, `ng`) is Ready-with-gaps, with a Claude-derived-only delta catalog. Inbound consumers from Check 6 are also Ready-with-gaps but matter most: `brief` must give each shared node an explicit transition decision, and `uplift` will not migrate one in place without it.